Listing the workloads in a namespace, an on-call engineer at an e-bike rental app searches for whatever refreshes the proxy's certificate and finds nothing. The team supplied that certificate itself when it connected claude.ai to the internal booking server.

Nothing is missing. When an MCP tunnel in Claude Enterprise uses the **Your own server certificate** option, the deployment runs neither a setup component nor a renewal job. In this option you create a dedicated certificate authority (CA), and you issue the certificate for the stack's proxy (`mcp-proxy`) from it. The benefit is that the CA key stays out of the deployment. The cost is that renewal is your task, and it must be done before the server certificate expires. Installs that use `kubectl apply` or Kustomize need this option, so they always carry that duty.